A car-wash chain's back-office automation had run on Claude Haiku 4.5 for months. After the developer pointed it at `claude-haiku-5-5`, several different jobs failed with 400 errors, and she needed to know what to search the codebase for.

Four things carried over unchanged from Claude Haiku 4.5 return a 400 error on Claude Haiku 5.5 in the Messages API:

- `thinking: {"type": "enabled", "budget_tokens": N}`. Change it to `{"type": "adaptive"}`.
- A prefill, meaning a final assistant turn in `messages` for the model to continue. End `messages` with a user turn.
- The `computer_20250124` computer use tool. Declare `{"type": "computer_toolset_20260801"}` in its place.
- The `fine-grained-tool-streaming-2025-05-14` beta header, when the request also has a toolset entry. Set `eager_input_streaming: true` on each user-defined tool that needs fine-grained streaming.

The header fails only in combination with a toolset entry, so she fixes it together with the computer use change.